`tools` (`Tools` in C# and Go) is the array on a Claude Managed Agents (beta) agent that holds permission policies, the rules for which tool calls can run. You set them when you create the agent. A policy for a whole toolset goes in that entry's `default_config.permission_policy`, as in this Python entry:

```python
{
    "type": "agent_toolset_20260401",
    "default_config": {
        "permission_policy": {"type": "auto"},
    },
}
```

Java and PHP call the field `defaultConfig.permissionPolicy`, while C# and Go call it `DefaultConfig.PermissionPolicy`.